`client.Beta.Sessions.Events.StreamEvents` opens the server-sent events (SSE) stream of a Claude Managed Agents session in the Anthropic Go SDK's beta namespace. That stream delivers only events that occur after it opens. Calling `client.Beta.Sessions.Events.Send` with the user message beforehand is a pitfall, because anything that happens between the send and the opening of the stream is missed. The "stream-first" order avoids the gap: open, then send. Below, `params` is an `anthropic.BetaSessionEventSendParams` holding the user message.

```go
stream := client.Beta.Sessions.Events.StreamEvents(ctx, session.ID, anthropic.BetaSessionEventStreamParams{})
defer stream.Close()

if _, err := client.Beta.Sessions.Events.Send(ctx, session.ID, params); err != nil {
    panic(err)
}
```